Seventeen tools appear on the Claude marketplace listing for one visual-content integration, and eight of them fall outside its search and licensing groups. Two image-and-video pairs are among the eight: `get_comp_image` with `get_comp_video`, and `get_images_details` with `get_videos_details`. The other four are `asset_grid_by_ids`, `build_brief`, `confirm_curated_set`, and `show_selection`. The integration is the Getty Images MCP server for Claude.